`extend/add-a-breakout.md` is the recipe in the anthropics/agent-sdk-workshop repository that explains how to create a sixth breakout for your own use case. A breakout in this Agent SDK workshop is a folder under `02-breakouts/` with a `config.py` for its tools and prompt and a `data/` folder for its JSON. The recipe is the detailed version of the five-minute quick start, which begins by copying `extend/_template` into `02-breakouts/`.